A Git command that fails over SSH inside Claude Code's Bash sandbox, which restricts the hosts that Claude's shell commands may contact, can be missing access to port 22. Listing the host as `github.com:443` leaves that port out, so the host should appear without any port. A corporate proxy has to let port 22 through as well. Bitbucket Cloud adds one more case: allowing `bitbucket.org` does not extend to `ssh.bitbucket.org`, so a remote on that host needs it listed separately. The host entries belong in the `sandbox.network.allowedDomains` list.